At a mid-sized events agency, the operations manager doubles as the person who looks after software accounts. She wants planners to open Claude on Monday with the team's tools already attached, and she asks what she has to do beforehand.

Anthropic's enterprise-managed authorization, announced on June 18, 2026, asks two things of the organization. The first is to connect its identity provider, the system that governs employee access, to Claude; Okta was the one supported at launch. The second is to choose which MCP connectors to enable. These connectors use the Model Context Protocol to give Claude context from work tools. After that, the planners have no authorization step of their own: when an employee logs in, their connectors are already there.